**I'm writing a runbook for unclear MCP issuer registrations. Which codes can accompany an "unconfirmed" result?**

Four `result_code` values are defined for `outcome` "unconfirmed" on the Compliance API activity `mcp_server_managed_auth_issuer_registered`, which logs requests that an authorization server trust an identity issuer for enterprise managed authorization (auto-connect):

- "authorization_server_unavailable": the server could not be reached, did not answer in time, answered with a server error, or sent an answer too long to read.
- "authorization_server_redirected": it answered with a redirect, which is not followed.
- "authorization_server_invalid_response": its answer could not be understood.
- "internal_error": an error occurred at Anthropic, so it is not known whether the request was sent.

In each case the issuer may or may not be trusted. More codes may be added over time.